**Claude Tag in Slack and in Microsoft Teams: a comparison of status**

Anthropic's page about bringing Claude Tag to Microsoft Teams names two platforms, Slack and Microsoft Teams. They stood at different stages when Anthropic made the announcement.

| Platform | Anthropic's wording | Status at the time of the announcement |
|---|---|---|
| Slack | "launched in Slack" | Claude Tag had already launched there. |
| Microsoft Teams | "is now coming to Microsoft Teams" | Claude Tag was announced as on its way. |

**Where did Claude Tag launch?** It launched in Slack.

**Which platform did Anthropic announce after Slack?** Anthropic said that Claude Tag is coming to Microsoft Teams.

**Did the announcement describe the Teams version as launched?** It did not. The word "launched" applies to Slack, while the Teams version is described as "coming".

**Where did Anthropic publish this?** The statement is on a claude.com form page whose address ends in `claude-tag-teams-waitlist`, and its headline reads "Claude Tag is coming to Microsoft Teams".